**Retention arrangement or some other setting?**

If a data retention arrangement such as zero data retention (ZDR) is what stops a browser from calling the Claude API directly, the 401 reads `CORS requests are not allowed for this Organization` followed by `because of custom retention settings`. That wording shows up in no other situation. Should any different setting be doing the blocking, the same message continues `because of its settings`. Neither variant reflects a bad credential, and neither can be fixed by altering the browser request, so route the call through your own back end.